Claude for PowerPoint, Anthropic's add-in for PowerPoint on Pro, Max, Team, and Enterprise plans, supports both connectors and Skills. Connectors pull external context into a deck. Skills apply reusable task recipes. The two serve different needs: a connector supplies information from outside the presentation, while a Skill supplies a recipe that can be applied to a task again.